Picture a session that ran 20 days ago on a self-hosted Claude Managed Agents server and another that ran 40 days ago. When risk detection first reviews sessions, the 20-day-old one falls inside the period it covers and the 40-day-old one falls outside. The dividing line sits at 28 days, the lookback window of the first risk detection check.